Delete RBAC Group Claude Code Managed Settings is a beta organization endpoint of the Claude API with two effects. It deletes the Claude Code managed settings of the RBAC Group identified by the `rbac_group_id` path parameter, and it also removes that group from `rbac_group_order`, the organization's RBAC Group order.

```
DELETE /v1/organizations/claude_code/managed_settings/rbac_groups/{rbac_group_id}
```